**Q: Can a hook in Claude Code block the shell commands embedded in a skill before they run?**

Claude Code 2.1.332 added a hook event for this, named `PreSkillShellCommand`. A hook on that event can refuse the inline shell commands of a skill or a command as it loads.

There is one compatibility warning. On Claude Code 2.1.331 and older, a settings file that names `PreSkillShellCommand` opens a dialog at start. If the same settings file is read by an installation that has not reached 2.1.332, that installation shows the dialog when it starts.